`Start()` is the call that begins active speaker tracking on an active video element, the element that auto-follows whoever is talking in a Zoom Meeting SDK Custom UI app. According to the Zoom plugin's Windows example in anthropics/knowledge-work-plugins, calling `Show()` alone is not enough. The example positions the `IActiveVideoRenderElement`, shows it, and then starts it.

```cpp
pActive->SetPos(activeRect);
pActive->Show();
pActive->Start();  // Begin auto-tracking active speaker
```